The `mcp_servers` array on a Claude Managed Agents agent describes where its MCP (Model Context Protocol) servers are, and nothing about how to log in to them. Each entry has `type`, `name` and `url`, and there is no auth field. OAuth credentials for those servers go into a vault, the credential store that is attached to a session through `vault_ids` when the session is created. The agent definition can therefore be reused without holding a secret.

```json
{
  "mcp_servers": [
    { "type": "url", "name": "linear", "url": "https://mcp.linear.app/mcp" }
  ]
}
```